Fail is the result that skill and plugin scanning, available on Claude Enterprise plans, returns when it detects malicious content in a skill or plugin. The item is blocked. It can't be used unless someone in the organization with the right permission allows it, and a banner explains the specific reason it was flagged.